# Which Claude Code cloud feature fits the job?

Claude Code can run sessions on cloud infrastructure, and several features build on or sit beside these cloud sessions. Cloud sessions are available on Pro, Max, Ultra, and Team plans, and to Enterprise users with a seat that includes Claude Code. Each need below maps to a different feature.

**"I have one large body of work that splits into many pieces."** Use a project. A project is a single conversation in which Claude coordinates parallel cloud sessions on your repositories and reports back to you.

**"I want a thorough review of this code."** Use Ultrareview, which performs a deep code review with multiple agents inside a cloud sandbox.

**"This work should happen without me starting it."** Use cloud scheduled tasks. They have three kinds of trigger: a schedule, an API call, or a GitHub event. Each run is a cloud session.

**"My team wants to reach Claude from Slack."** Use Claude Tag, an @Claude in Slack that the organization manages. It runs on the same cloud infrastructure that cloud sessions use.

**"My sessions need a particular variable, a setup step, or different network access."** Edit the cloud environment. Network access, environment variables, and setup scripts for cloud sessions are all configured there, and every cloud session runs in one.

| Need | Feature |
| - | - |
| Coordinating parallel sessions | Projects |
| Deep multi-agent review | Ultrareview |
| Automation by schedule, API call, or GitHub event | Cloud scheduled tasks |
| @Claude in Slack | Claude Tag |
| Session configuration | Cloud environments |